**Stateless event delivery on an MCP server**

A Model Context Protocol (MCP) server can deliver events while remaining stateless. In SEP-3415, the Events Extension created 2026-10-05, the non-normative guidance for server SDKs describes how: each incoming request triggers a call to the check function (the author's code for finding changes after a cursor), and the SDK returns that result as the response. The delivery mode that works this way is poll, requested by clients through `events/poll`.